**How time is divided in a client review meeting**

Two to three minutes for a market overview open the meeting. Portfolio performance then gets 5 minutes, and the allocation review another 5. Planning updates take 5-10 minutes, and a final 5 minutes go to action items. This five-part timed agenda is what Claude is asked to produce in Step 4, Talking Points, of the `client-review` skill, which is part of the meeting-prep-agent plugin in Anthropic's anthropics/financial-services GitHub repository.